**Q: To save storage, we store only what follows the latest `compaction` block in each Claude conversation. We're now adding an async video-rendering tool. Does the policy need an exception?**

It needs one. With compaction at a token threshold (the `compact_20260112` edit) on the Claude Messages API, the messages before a `compaction` block can normally be dropped. That changes when an async tool call was still running at the block. In that case, keep the earlier messages so that the call can still accept results.

The end of the call doesn't release you from this rule. If a render was in progress at the block and finishes a few turns later, the messages before the block still stay. Your storage code therefore has to record whether any async call was running when the block was produced.